To give an engineering channel GitHub and data warehouse access, or to keep a CRM connection inside one private channel, an admin applies a channel-level override. Without an override, a channel inherits by default what was set for the whole workspace: the baseline connections and skills available to Claude everywhere. That workspace-level baseline is what Anthropic calls the identity, and this pattern of inheritance and override is how permissions are arranged under agent identity in Claude Tag, the product that places Claude in shared team channels.